The lead of a mobile team, Ingrid, has posted three reminders that Opus 4.6 is retired for her project, yet people still select it. She wants the tool itself to refuse.

A `PreModelSwitch` hook in Claude Code does this, starting with v2.1.251. It runs before a requested model switch and has three possible outcomes: cancel the switch, ask the user for confirmation, or let it proceed. There are two simple ways to cancel. The hook can exit with code 2:

```bash
echo 'Opus 4.6 is retired for this project. Use a newer model.' >&2
exit 2
```

Or it can return JSON with a top-level decision:

```json
{"decision": "block"}
```

Ingrid's hook should check `to_model` in its input first, because Claude Code runs every `PreModelSwitch` hook regardless of matcher when it cannot determine the target's canonical name. Switches Claude Code makes itself, such as automatic fallback, skip this hook.